**The device's `git` and plugin marketplaces in Claude Desktop on 3P**

The `git` installed on the device is what Claude Desktop on 3P (third-party inference) runs to clone a git plugin marketplace. When the app runs it for that purpose, `git` reads git's system-level configuration. It does not read the user's own git configuration, so settings that a person keeps at the user level play no part in the clone.